A first-year analyst has finished reviewing a sell-side presentation and holds a page of unsorted notes. He doesn't know what should come first in the write-up or how to close it.

The ib-check-deck skill in the Pitch Agent plugin, from Anthropic's anthropics/financial-services repository, supplies a Markdown template that settles the order. Its title carries the presentation's name, and five top-level sections follow:

```markdown
# Deck Check Report: [Presentation Name]

## Summary
## Critical Issues
## Important Issues
## Minor Issues
## Final Checklist
```

The counts come first, the findings follow from most severe to least severe, and the checklist ends the report. The analyst replaces `[Presentation Name]` with the deck's name and moves each note under the heading that matches its severity. Critical items must be fixed before client delivery, Important items should be fixed, and Minor items are polish.